**Lorikeet: An AI Concierge Platform in the Claude Marketplace**

Lorikeet appears as a plugin in the Claude marketplace on claude.com, where its listing carries the tagline "A universal concierge for complex businesses." The listing has an Add to Claude link for adding the plugin to Claude.

The tagline summarizes how the company describes its product. According to the listing, Lorikeet is a platform used by complex and regulated businesses to give their own customers a universal concierge. That concierge is delivered through AI agents, and the agents operate over three channels: voice, chat and email. Two parties are involved in this description. The business is the one that uses the Lorikeet platform, and the business's customers are the ones whom the agents serve.

Lorikeet also makes a claim about how the agents are designed. It says they rest on a unique architecture with two priorities. The first is flexibility. The second is the ability to take actions that solve a customer's problem, even in the most challenging circumstances. Lorikeet contrasts this with agents that only tell customers to self-serve.

On the question of who uses the platform, Lorikeet names categories of business. It says its customers include global FinTech companies, HealthTechs and crypto marketplaces, along with other complex businesses. Both the architecture description and the account of customers are Lorikeet's own statements about itself, made in its marketplace listing.